# Reading an artifact export record in the Compliance API

The Compliance API in the Claude API lists an organization's activities at `GET /v1/compliance/activities`. One activity type, `claude_artifact_exported`, is written when content leaves an artifact, for example when a person saves a file from an artifact's page or sends a Claude Docs, Sheets or Slides file to Google Drive. One export can produce more than one activity, and some exports by an artifact's code are not recorded. Four fields describe the circumstances of each export.

**How it was made.** `acted_through` is `claude_tool` when Claude performed the export. The `actor` field then names the person Claude acted for or the agent Claude acted as. A null value means the export came from the artifact's page or its code. The schema also lists `unspecified`. The field is always present, and new values may appear over time.

**Whether the person was an outsider.** The activity is recorded in the artifact owner's organization. `actor_outside_organization` is true when the person belongs to a different organization, as with someone invited to the artifact by email. This boolean is always present too.

**Where it went.** `export_destination` takes one of `device`, `google_drive`, `notion` or `unspecified`. Here `unspecified` has a precise meaning: a Claude Docs document was served as a file or as Markdown to copy, and it may never have been saved anywhere. The field is always present, and its list of values may grow.

**How large it was.** `size_bytes` gives the exported file's size in bytes. It is null when the size is not known, which is different from a file of zero bytes.